`use anthropic::Upload;` and `use anthropic::types::messages::{ContentBlockParam, DocumentBlockParam};` are imports from the Anthropic Rust SDK for code that uploads a PDF to the Files API and asks Claude about it.

```rust
use anthropic::Upload;
use anthropic::types::messages::{ContentBlockParam, DocumentBlockParam};
```

The first line brings in `Upload`, which describes the file being sent. The second brings in two content block types: `DocumentBlockParam`, whose `from_file_id` constructor refers to the uploaded PDF, and `ContentBlockParam`, whose `text` constructor holds a prompt such as "Summarize this report."